**How do I get Claude API tool arguments to stream as they're generated?**

Set `eager_input_streaming: true` on the tool in a streamed request. Normally the Claude API holds each tool-input parameter back, buffering and validating it before sending any of it. The flag turns that buffering off for the tool that carries it.

Three things change in what you receive. Fragments of the input stream as they are generated, the first fragment arrives immediately, and the fragments are longer. The setting works per tool, so put it on each user-defined tool whose input you want to see early. Because the usual validation guarantee goes away, your client needs a way to handle invalid JSON. On Claude Opus 5.6 and Claude Sonnet 5.6, a tool that also sets `strict: true` is still checked, and its input can arrive all at once at the end.